**Async output from Claude Agent SDK hooks**

An async output tells the agent to continue immediately instead of waiting for a hook to finish, which is otherwise the Claude Agent SDK default. The signal is `async: true` in TypeScript and `async_` in Python, where the underscore avoids the reserved keyword. Because the agent has already moved on, async outputs can't block, modify, or inject context into the operation. They suit only side effects such as logging, metrics, webhooks or notifications.

```python
return {"async_": True}
```

```typescript
return { async: true };
```